**On-call handoff: Agent Sandbox recovery in progress**

*Context.* Our GKE cluster for self-hosted Claude Managed Agents reached 1.37.2-gke.1325000 before we finished moving the Agent Sandbox API from `v1alpha1` to `v1beta1`. Both versions were listed at the start of the shift.

*Done.* I ran step 5 of the move, which patches the four Agent Sandbox resource types to record `v1beta1` as the only stored version. That patch could make every object of a type unreadable. Step 4 had not patched every object on 1.36.3-gke.1767000 or a later 1.36 version, so I asked Google Cloud support before running it.

*Not done.* Step 5 doesn't close the recovery. Please continue:

1. Repeat this until only `v1beta1` shows:

   ```bash
   kubectl api-versions | grep agents.x-k8s.io
   ```

2. Apply the fix for that result. The `cma` environment was never switched. Once GKE has removed `v1alpha1`, its `helm upgrade` fails with `no matches for kind "SandboxTemplate"`, and the sandbox chart has to be reinstalled. Don't start while `v1alpha1` is still listed.
3. Confirm the move's requirements first: a server on the latest release, that release's archive with images pushed, Helm 3 or Helm 4.1.1 or later, cluster administrator rights, and automated sync turned off. Rehearse on staging if you can.
4. Check the migration.

*Watch for.* Our admission policy may refuse Secret edits in step 6, the loop that updates owner references across `pvc,secrets,pods,services`. If so, remove `secrets,` from that list and rerun. From then on, whenever a sandbox created before the move is deleted, delete its Secrets, the ones named with the prefix `<sandbox-name>-nonce`. Otherwise the session can't get a new sandbox.